**When Claude searches your email**

With the Gmail connector, a search of your mailbox happens only when something you ask calls for it, such as "Find emails about the Q4 budget review". One case departs from this request-driven rule, with connected apps checked every few hours. That exception is Claude Duet.